A `text` block takes the place of an image whenever the MCP connector (beta) leaves out an image returned by a Model Context Protocol (MCP) tool. The developer and Claude both receive this substitute, and the Messages API response carries on. It states that an image was left out, though the wording can change. Code should therefore look at each block's `type` before treating the block as an image.